A lab technician has just had Claude save a rule: any dog description must use only words starting with A. She types her request in the same conversation, the answer is perfect, and then she doubts it. Claude could simply be following what she said a few messages earlier.

Testing a skill, meaning a saved folder of instructions that Claude opens when needed, takes a clean start. She opens a new chat so that Claude can't see the earlier conversation and only the skill carries over. If memory is on, she turns it off for this chat only, and she does so before sending the first message; the Help Center shows how. Facing an empty chat, she sends:

```
Describe a dog.
```

The reply shows whether the skill works unaided, since every word should begin with A.